Team context and stakeholder threads are the two things that the chat connection supplies to Anthropic's product-management plugin, found in the knowledge-work-plugins repository. The plugin reaches external tools through MCP connections, which its README sorts by category, such as chat, project tracker and knowledge base. For the chat category, the tool that comes included is Slack.